An engineering director, Beatrix, wanted new staff at her insurance software firm to start on the same model in Claude Code without each person choosing it by hand. One new hire, meanwhile, asked what an unfamiliar label in his model picker meant.

Claude Code 2.1.196 added support for organization default models. An admin sets the default in the org console. A user who has not picked a model personally sees it when running:

```
/model
```

There it appears as "Org default" or as "Role default". The label shows under one condition: the user hasn't picked a model themselves. Beatrix's path is to have an admin set the model in the org console. Her new hire's label meant that he had made no selection of his own and that the default shown came from the organization's setup.